`customHeadersHelper` is a setting that version 0.3.341 of the Claude Agent SDK for TypeScript added. Its value is a command, and that command prints HTTP headers as JSON. The headers it prints are added to two kinds of traffic: model requests, and requests sent to a Claude apps gateway.